**Removing an organization's External Storage in the Claude API**

An organization that wants to remove one of its External Storage entries sends an HTTP `DELETE` request to `/v1/organizations/external_storage/{external_storage_id}`, replacing the placeholder with the ID of that storage. This route sits among the Claude API's organization endpoints and is in beta. Its name is Delete External Storage. Some storage is refused with an HTTP 400 that explains the next step, so callers should check the response.